**Q: About half our laptops still run an older Claude Desktop build. Can I push `workspaceVmDiskSizeGB` in the managed config now and let the stragglers catch up?**

Hold off until the fleet is updated. `workspaceVmDiskSizeGB` is the newer name of `coworkVmDiskSizeGB`, one of six Claude Desktop on 3P keys renamed in version 19.28495.0. A device on an earlier version leaves the setting unset when it gets the newer name, and it can turn off other settings too, so the effect may reach beyond that one key.

Update every device to 19.28495.0 or later first, then change names. Until then, keep `coworkVmDiskSizeGB`, which both older and newer versions read. The same order applies to the other renamed keys, such as `allowedEgressHosts` (earlier `coworkEgressAllowedHosts`).